A car inspection app must outline dents on the full-size photos that mechanics upload, and the developer sends those photos to Claude unmodified. After she switched models, every outline drifted, with no error to explain it.

When the Claude API downscales an image, returned coordinates describe the smaller version. To map them back, clamp each value to the resized dimensions and then scale, as in this Python function:

```python
def to_original(x, y, original_width, original_height, resized_width, resized_height):
    x = min(max(x, 0), resized_width)
    y = min(max(y, 0), resized_height)
    return (x * original_width / resized_width,
            y * original_height / resized_height)
```

The resized dimensions must come from the limits of the model she actually called. Claude 4.7 and later models allow 2576 px and 4784 visual tokens, and all other models allow 1568 px and 1568 tokens. Using the wrong tier silently shifts every coordinate.